**Logging failures from the Claude IP allowlist endpoints. Which response fields should I capture?**

Capture the HTTP status, the message and the whole `error.details` object. The Admin API's IP allowlist endpoints (beta, header `anthropic-beta: admin-ip-allowlist-2026-10-22`) use the standard Claude API error format. The specific code is in `error.details.error_code`, and any extra fields sit beside it in `error.details`. For instance, `current_ip` comes with `ip_allowlist_would_lock_out`, and `ip_range` comes with `ip_allowlist_duplicate_range` and `ip_allowlist_range_too_broad`.

A plain 400, as opposed to one of those named cases, means that something in the request isn't valid: the body, one of the ranges, a query parameter or the `anthropic-version` header. The message names the field to fix, which is why it belongs in your log.